A path that your organization denies can stay closed to Claude's file tools in Claude Code while sandboxed commands read it anyway. The file tools continue to respect `Read` deny rules and **Block reads outside working directories**, a setting in the Enterprise Admin Console. For sandboxed commands, a developer can get past both of those, and past `sandbox.filesystem.denyRead` too, by changing their personal settings. The key they add there, listing the paths to open, is `sandbox.filesystem.allowRead`.